**I assumed I could wire Claude Tag to GitHub so it fires on every new PR opened in our repo. What's the message for that?**

There isn't one. You can't set up a Claude Tag routine from Slack that fires on repository events such as every new pull request. The one way Claude Tag reacts to GitHub events is a subscription to a single pull request. Once subscribed, Claude wakes on activity on that pull request, such as a comment, a failed check, or a merge.

Name the specific pull request and repository, then say what to report:

```text
@Claude subscribe to PR #482 in acme/data-pipeline. When CI finishes or a review lands, post here, and tag me if anything failed.
```